**Comparing the two skills in the Aiven plugin for Claude**

The Aiven plugin for Claude bundles two skills, `aiven-getting-started` and `aiven-postgresql`, together with a connector named Aiven that connects to `mcp.aiven.live`. Each skill comes with a description of what it covers and when it applies, and the two descriptions answer different questions.

*How does an agent reach a running service?* This is the concern of `aiven-getting-started`. The skill is meant to take an agent from zero to a working Aiven service, and it is described as doing so whether or not there is an Aiven account and without pausing to wait for a human. Its trigger is a user request for a database or data service, with PostgreSQL given as one example.

*What is PostgreSQL on Aiven, and where does it run?* This is the subject of `aiven-postgresql`, which covers fully managed, open-source PostgreSQL on Aiven. Seven clouds are named for it: AWS, Google Cloud, Azure, DigitalOcean, OVHcloud, UpCloud and Oracle Cloud. A further option, labelled BYOC, places the database in the customer's own cloud account.

PostgreSQL is where the two skills overlap. The getting-started skill is defined by a stage, the path from nothing to a working service, and applies to requests for databases and data services generally. The PostgreSQL skill is defined by a single technology and the clouds in which Aiven offers it.